# Worked Example: Adding Claude Platform on AWS to an Account That Is Already Linked

A team uses Claude on Amazon Bedrock. Some months ago it linked its AWS account to its Anthropic organization by following the "Link a cloud account" setup steps. A linked cloud account is one that an organization has proved it administers, so that its approved Anthropic programs can apply there. The team now sets up Claude Platform on AWS in the same account.

**What changed.** The account has a new Claude Platform organization that was set up after the link was made. A refresh handles this: it verifies the account again and links the new Claude Platform organization to the team's organization. The same applies to a Google Cloud project where Claude Models on Google Cloud (Anthropic managed) is set up after linking.

**What the team checks first.** The link that a refresh creates is one the team can't undo itself. So the team checks for reasons to wait, exactly as it would before linking an account. Before linking, an organization contacts its Anthropic account team if the account already has zero data retention (ZDR) or a data retention exemption, or if it offers ZDR to end customers.

**The refresh.** Finding no reason to wait, a team member goes to the Verification Portal, where organizations request Anthropic's programs, opens the account on the **Linked accounts** page, and clicks **Refresh**. The button is there because this is an AWS account linked with the standard steps. Only AWS accounts and Google Cloud projects linked that way have it.

**A second account.** Later the team starts using Claude in another AWS account that needs the same programs. That calls for a new link, which counts toward the default of 10 accounts on each cloud.